`managed-agents/self-hosted-sandboxes/CLAUDE.md` is a file in the anthropics/claude-quickstarts repository that serves as the runbook for four demos of running Managed Agents sessions on infrastructure you control. The four are `docker/`, `docker-memory/`, `archil/` and `openshell/`. They are called poller demos because a process on the host polls a self-hosted environment for sessions to run. The file gives operating steps, while the design is explained in the `README.md` of that directory and in the `README.md` of each demo directory.